**Zoom Video SDK, Windows: how do I read a raw frame's size and orientation, and does the frame object do ref counting?**

Both come from `YUVRawDataI420`, the raw video frame interface described in the Windows API reference of the partner-built Zoom plugin (anthropics/knowledge-work-plugins). `GetStreamWidth()` and `GetStreamHeight()` give the dimensions, and `GetRotation()` returns 0, 90, 180 or 270. The remaining metadata getters are `GetSourceID()`, `GetTimeStamp()` and `IsLimitedI420()`. Reference counting is supported through three methods: `CanAddRef()`, `AddRef()` and `Release()`.

```cpp
virtual unsigned int GetStreamWidth() = 0;
virtual unsigned int GetStreamHeight() = 0;
virtual unsigned int GetRotation() = 0;  // 0, 90, 180, 270
virtual unsigned long long GetSourceID() = 0;
virtual unsigned long long GetTimeStamp() = 0;
virtual bool IsLimitedI420() = 0;

// Reference counting
virtual bool CanAddRef() = 0;
virtual bool AddRef() = 0;
virtual int Release() = 0;
```